**Q: I've been searching one Claude Platform thinking page for both `budget_tokens` rules and Claude Opus 5.6 samples. What am I missing?**

You need two pages, because extended thinking and adaptive thinking are documented separately on Claude Platform.

For `budget_tokens`, open the extended thinking page, `https://platform.claude.com/docs/en/build-with-claude/extended-thinking.md`. It covers extended thinking's parameters and the requirements that `budget_tokens` has to meet.

For the Claude Opus 5.6 examples, go to the adaptive thinking page, `https://platform.claude.com/docs/en/build-with-claude/adaptive-thinking.md`. Besides those examples, it covers how to set up adaptive thinking and the effort levels. A simple way to remember the split: `budget_tokens` goes with extended thinking, while effort levels and Claude Opus 5.6 usage examples go with adaptive thinking.